# Exercise: plan two clusters for self-hosted Claude Managed Agents

**Problem.** A company will run sandboxes on one Amazon EKS cluster and one on-premises Kubernetes cluster. Sessions sometimes wait 10 days for a message, the longest outage to plan for is 2 days, and nobody archives sessions. Decide the chart values and node setup.

**Platform.** In each cluster's `cma-values.yaml`, `platform` is `eks` for the first and `generic` for the second (`aks` is the remaining non-GKE option). Both need the upstream Agent Sandbox controller with its extensions and a network plugin that enforces NetworkPolicy. Start from the complete values files in the archive's `kubernetes/chart/examples/` folder.

**EKS nodes.** Build a node group where gVisor's `runsc` is a containerd handler named `runsc`. Apply the label `cma.anthropic.com/sandbox-node=true` and the taint `cma.anthropic.com/sandbox-node=true:NoSchedule`. The `gvisor` RuntimeClass is registered by the chart.

**On-premises nodes.** Supply a RuntimeClass for gVisor or another sandboxed runtime and enter its name in `runtimeClass.name`. Should the nodes support neither gVisor nor Kata, `runc` works at the cost of isolation, because sandboxes share the node's kernel.

**Retention.** The EKS example deletes a session's files after 7 idle days, too soon for a 10-day wait. `dispatcher.retentionDays` should exceed 10 + 2 = 12 days:

```yaml
platform: eks
dispatcher:
  retentionDays: 14
```

The dispatcher, which manages sandbox pods, can now delete a volume whose sandbox has been stopped for 14 days. A session that resumes afterward finds `/workspace` without its files, apart from new clones of its repositories. On the generic cluster the value must be set as well, since the chart default of `0` disables this cleanup.

**Caveats.** Applied to a running install, the value counts days already stopped, so deletion can start within about 5 minutes. The dispatcher can also hold a volume longer, so archive any session whose files must go.